Telling a defect apart from a wish or a question often comes down to how the customer words the ticket. A customer saying "How do I make it work?" has a How-to question, one saying "I want it to work differently" has a Feature request, and one saying "It used to work and now it doesn't" has a Bug. Ambiguous tickets should tilt toward Bug, since "it's better to investigate than dismiss." Claude receives this guidance from the ticket-triage skill in Anthropic's customer-support plugin.